**Q: Our company just signed up for Claude on the Team plan. Who is legally considered to be in charge of the data our employees type into it?**

Your company is. When a commercial customer creates a Claude for Work account, meaning a Team or Enterprise plan, Anthropic's Commercial Terms of Service make that customer the "Controller" of the data submitted by its Users. The Users are the people on your account who send data to Claude. Being the Controller means your organization decides who belongs to the team and instructs Anthropic on how submitted data can be used. Anthropic takes the other role, "Processor," and handles the data on your behalf. This description is for commercial products. Consumer plans such as Claude Free, Pro and Max are addressed separately.